**Skills and plugins in Claude Code 2.1.69**

Claude Code 2.1.69, released on March 5, 2026, brought several additions for people who build and distribute skills and plugins. A skill's content is written in a SKILL.md file, and plugins can be installed from marketplaces.

On the skill side, the release added `/claude-api`, a skill for building applications with the Claude API and the Anthropic SDK. Authors writing their own skills gained the `${CLAUDE_SKILL_DIR}` variable. Placed in SKILL.md content, it refers to the directory of the skill itself, so an instruction can point at a neighboring file. In this illustration the file name is the author's own choice:

```
Follow the checklist in ${CLAUDE_SKILL_DIR}/checklist.md
```

Plugin authors received two conveniences. The `git-subdir` plugin source type points to a subdirectory within a git repo, which suits a plugin stored in one folder of a larger repository. The `/reload-plugins` command activates pending plugin changes without a restart of Claude Code.

Administrators who govern plugin installation were given two controls in the same version. Claude Code shows a trust warning before a plugin is installed, and `pluginTrustMessage`, set in managed settings, appends organization-specific context to that warning. The text is added to the warning and does not replace it. The second control extended `strictKnownMarketplaces` with `pathPattern`, which matches file or directory marketplace sources by regular expression and works alongside `hostPattern` restrictions.